A Ruby on Rails app for wedding florists generates arrangement descriptions with Claude through Vertex or Bedrock, depending on a setting. A spec in its test suite compares a pinned string with a version constant borrowed from each client class, as a home-made alarm for library changes. After the SDK upgrade, the spec can't find either constant.

The Claude API Ruby SDK release for API version `2026-10-21` removes both of them:

```ruby
Anthropic::VertexClient::DEFAULT_VERSION   # removed
Anthropic::BedrockClient::DEFAULT_VERSION  # removed
```

The removal applies to the two clients alike, so switching the setting from one platform to the other won't bring the value back. As part of the upgrade, search the project for `DEFAULT_VERSION` and delete or rewrite every reference that points at `Anthropic::VertexClient` or `Anthropic::BedrockClient`, including this spec.